**I'm writing a reporting tool that has to handle both Claude Console organizations and Claude Enterprise ones. Does any single usage API cover both?**

The Usage and Cost Analytics API (beta) serves both, although the credential differs by product:

| Organization type | Credential |
| --- | --- |
| Claude Console (Claude Platform) | Admin API key (`sk-ant-admin01-...`) or another Admin API credential |
| Claude Enterprise (claude.ai) | Analytics API key |

The legacy options each cover one side only. The Usage and Cost API is unavailable to Claude Enterprise, and the cost and usage endpoints of the Claude Enterprise Analytics API are unavailable to Claude Console organizations.